**Steps to dictate a prompt in the Claude app?**

**Answer:** Dictation, which turns speech into a written prompt, works like this in Claude for iOS and Claude for Android:

1. Open the app and start a new chat with Claude.
2. Tap the microphone icon on the right side of the chat input field.
3. Speak your prompt.
4. Tap the arrow icon to send it.

On first use, you need to select your preferred language after tapping the microphone, and you can change that choice later in Settings. Tapping the "X" icon instead of the arrow cancels without sending. The prompt appears as text in the chat window, and Claude's response is text too.